While preparing a game studio's developers to move Git from SSH to HTTPS, IT lead Hana opens the configuration for Claude Desktop on third-party (3P). Her entries for Azure DevOps and AWS CodeCommit in the list of allowed hosts both end in `:22`.

That suffix calls for action. On 3P, if an entry for either service ends in `:22`, the administrator should allow the service's HTTPS host on port 443. Hana does this for both services in `allowedEgressHosts` (earlier name `coworkEgressAllowedHosts`). For Azure DevOps, the HTTPS host is the one in the repository's `https://` URL, such as `dev.azure.com`.

The move is needed because Git over SSH to these two services will stop working in Claude Desktop chats and tasks, with a readiness date of January 4, 2027. Her developers still need HTTPS credentials and an `https://` remote on each clone.